**Q: I only touch our Claude agent's configuration when we deploy or when something breaks. Should I write an SDK script for that?**

Work at that cadence fits the Anthropic CLI, `ant`, better. Agents, environments, skills, vaults and files make up the control plane of the Claude API, and `ant` is the recommended tool for it. Agents and environments in particular are relatively static resources that you define, configure and debug once per deploy or ad hoc, exactly as you describe. The typical calls are `ant apply` for syncing definitions, `list` and `retrieve` for inspecting what exists, `archive`, and the `--debug` flag when you are troubleshooting. An SDK reaches the same API, but it is better saved for sessions and events in application code.